**Q: Weird one: memory stores that we attach as read-only now come up read-write, and nothing errors. This began when self-hosted Claude Managed Agents went from 0.16.0 to 0.20.0.**

Check whether your client sends the memory store's `access` value as a number. Releases after 0.16.0 swapped the meanings of those numbers, so a client that sends a number gets the other permission, and no error is returned. The reverse happens too: a number that used to grant write access now gives read-only.

Send the names instead: `read_only` or `read_write`. Anyone who is still preparing an upgrade from 0.16.0 or earlier should include this client change in the plan.